**Q: Looking at `index.md` in my math-proof siege run folder, one line shows two statuses. The first one is the official result, right?**

A: No, the second one holds. In the math-proof plugin's `/math-proof:siege` skill, `DIR/index.md` (DIR is the run directory) has one line per query, meaning per question sent to a worker. The basic line has three fields, and a query that was run again gets a suffix on the same line:

```
query | status | abstract
query | status | abstract | re-run: status | abstract
```

When the `re-run:` part is present, its status is the one in force. A query first listed as "partial" and then as "re-run: answered" therefore counts as answered when the judge plans the next round.